**Four misconceptions about `client.messages.create` in the Claude API TypeScript SDK**

*"User profiles are a beta feature."* They are non-beta. The namespace is `client.userProfiles`, and it provides `.create(...)` to make a profile, `.retrieve(id)` to fetch one by its id and `.list()` to enumerate them.

*"The application picks any string for `user_profile_id`."* This parameter of `client.messages.create` expects the profile id that comes back from the user profiles API. The sequence is to obtain the id, for example by calling `client.userProfiles.create(...)`, and then to pass it as `user_profile_id` on the message request.

*"A request has either a cached system prompt or a late instruction, never both."* The two work together on any model that supports mid-conversation system messages, which are `role: "system"` entries placed inside `messages`. The stable prompt stays in the top-level `system` array with `cache_control`, and the new instruction follows the latest user message:

```typescript
const response = await client.messages.create({
  model: MODEL_ID, // must support mid-conversation system messages
  max_tokens: 16000,
  system: [
    { type: "text", text: STABLE_SYSTEM, cache_control: { type: "ephemeral" } },
  ],
  messages: [
    ...history,
    { role: "user", content: userMessage },
    { role: "system", content: "Terse mode enabled - keep responses under 40 words." },
  ],
});
```

In this request, `STABLE_SYSTEM` is the unchanging prompt text, `history` holds the earlier turns and `userMessage` is the newest input. Because the top-level prompt is untouched, the cached prefix is preserved.

*"Such a request needs a beta header."* It needs none, and it goes through the regular `client.messages.create`. The gate is the model: one without support returns a 400 reading `role 'system' is not supported on this model`.